**Which settings have to be in my Claude Tag Terraform resource? I'd rather write only the one I care about.**

The `settings` argument itself is mandatory on both `anthropic_beta_claude_tag_slack_channel` and `anthropic_beta_claude_tag_slack_workspace`. Inside it, writing only one setting has a cost. An apply clears each of these five that is absent: `enabled`, `instructions`, `model`, `environment_id` and `guest_policy`.

A cleared setting stops being stored on that Slack channel or workspace, which then uses the inherited value. Whatever was stored before is gone and can't be recovered. If you declare only `model`, for example, the other four are cleared, so list every one whose stored value you want to keep. These resources use the Claude Tag API, which is in beta and limited to Claude Enterprise organizations.